An outdoor-events planner needs its agent to check conditions in a city using a forecast service that only the company's backend calls. Claude Managed Agents handles this with a custom tool: the agent asks for the call, and your application runs it and returns the result.

Declare it in the agent's `tools` array with `type: "custom"`, a `name`, a `description`, an `input_schema` describing the arguments, and a `permission_policy` object beside the schema:

```json
{
  "tools": [
    {
      "type": "custom",
      "name": "get_weather",
      "description": "Fetch current weather for a city.",
      "input_schema": {
        "type": "object",
        "properties": {
          "city": { "type": "string", "description": "City name" }
        },
        "required": ["city"]
      },
      "permission_policy": { "type": "auto" }
    }
  ]
}
```

The policy is written as an object with a `type`, here `auto`; the other policies are `always_allow` (the default) and `always_ask`. Calls arrive as `agent.custom_tool_use` events, and the backend answers allowed ones with `user.custom_tool_result`.